One edited Claude conversation can be rejected in one place and accepted in another. Say a job changes the `tools` of a saved history that contains thinking blocks, counts its tokens on the Claude API, and then submits it in a batch. The count may fail with a 400 saying "The block is bound to a different conversation". The batch item, sent without a mismatch setting, will never see that 400. What accounts for the batch outcome is leaving `prefix_mismatch_behavior` unset in Message Batches, where invalid blocks are dropped or, on some models, can pass through.